**`Single sign-on authorization needed` in Claude Code**

`Single sign-on authorization needed` is a warning from Claude Code's `/install-github-app` wizard. Before setup begins, Claude Code uses the GitHub CLI (`gh`) to check your access to the repository you picked. The warning appears when that repository's organization enforces SAML single sign-on and GitHub refuses the check because your `gh` token hasn't been authorized for the organization yet. The wizard prints it together with the steps to authorize:

```text
Single sign-on authorization needed
<owner>/<repo> belongs to an organization that enforces SAML single sign-on, and your GitHub CLI token isn't authorized for it yet.
```